The per-chat "Memory" control in the Claude apps (web, Claude Desktop, and the latest version of Claude Mobile) switches memory off for one conversation while the account-level memory setting stays on. In a chat started this way, Claude doesn't draw on what it remembers about you, doesn't search your past chats, and adds nothing to memory. The chat is still an ordinary entry in your chat history, which is where it differs from an incognito chat. Claude can also turn it up later when it searches past chats from your other conversations.